**What options does the `resources` capability have on an MCP server, and what does each one mean?**

It has two, both optional booleans. In the Model Context Protocol (MCP) 2026-07-28 schema, the `resources` field of `ServerCapabilities` is present if the server offers any resources to read, and its type is:

```ts
resources?: { subscribe?: boolean; listChanged?: boolean };
```

`subscribe` states whether the server supports subscribing to resource updates, meaning updates to individual resources. `listChanged` states whether the server supports notifications for changes to the resource list. A server that offers readable resources and declares neither flag uses the minimum baseline form:

```json
{
  "resources": {}
}
```